An odd-sounding product description came out of a furniture retailer's copywriting service, and the on-call engineer needs two answers: what settings that run really used, and which agent it started from. The run had per-session tweaks, so reading the agent alone would mislead.

Claude Managed Agents (beta) supplies both in the create response. For a session made with an `agent_with_overrides` object, the returned `agent` object reflects the configuration after the overrides are applied. Its `id` and `version` still identify the base agent and version, which makes the session traceable. Logging these at creation in Python captures both:

```python
session = client.beta.sessions.create(
    agent={
        "type": "agent_with_overrides",
        "id": agent.id,
        "model": {"id": "claude-sonnet-5-6"},
    },
    environment_id=environment.id,
)
print(session.agent.model.id)                    # resolved, after the override
print(session.agent.id, session.agent.version)   # base agent and version
```

Most session samples need changes on Amazon Bedrock.